**Q: My guess is that the speed-to-lead skill in Anthropic's Small Business plugin doesn't throw out a lead just for being rude. Is that so? And what happens when one message asks about several jobs?**

Your guess is right. The skill's rule is "Out of scope is about fit, not about tone." A rude inquiry that fits the owner's criteria is still qualified, and Claude is told to route it and let the owner decide.

For multi-part messages, the rule is "One inquiry, one bucket," a bucket being one of the skill's four sorting categories: Hot, Qualified, Unclear or Out of scope. If someone asks about three things, the inquiry is sorted on the one with the highest value.